The backend guide in the Claude for commerce repository supports developers who implement the blueprint's backend interface, the layer that connects a shopping or merchant agent to a business's own services. It walks through four topics: identity and credentials, ordered flows, checkout hand-off, and products with options. Claude for commerce is an open-source reference implementation of commerce agents on Claude, hosted on GitHub at https://github.com/anthropics/commerce-agents.